A nurse educator, Bea, asks Claude to make an interactive handout during a conversation, then wants to turn it into a page colleagues can open. Another week she makes something similar while working in Cowork on her desktop. Her hospital's Claude Enterprise organization has accepted Anthropic's Business Associate Agreement (BAA), and she wonders whether all three cases are treated alike.

They are not. What she made are Artifacts, and in Claude Enterprise they are eligible under the BAA only as artifacts in chat. Published artifact pages are not covered. Artifacts in Cowork (local mode) or Code (local mode) are not covered either, even if they are accessible in the organization. Of Bea's three cases, only the handout inside the chat falls under the BAA, so she keeps work there when she wants it within the agreement.